A connection reading one Claude Managed Agents session thread does not preview text from any other thread. Within that limit, a developer can follow a subagent's text while the model is still producing it by requesting `GET /v1/sessions/{session_id}/threads/{thread_id}/stream` with the `event_deltas[]` query parameter, the same one that the session-level stream takes. These previews are called event deltas, and thread streams gained them on July 22, 2026.